Checking whether an AWS account is ready to federate for Claude Platform on AWS, and finding its issuer URL, takes one AWS CLI call:

```bash
aws iam get-outbound-web-identity-federation-info
```

The setting itself gets switched on a single time for each account. If that was done earlier, repeating the step yields `[ERROR] (FeatureEnabled) ... already enabled`, which calls for no further action. The command that performs this one-time enablement of outbound web identity federation is:

```bash
aws iam enable-outbound-web-identity-federation
```